# Logging in the Anthropic TypeScript SDK: levels, coverage and exceptions

The Anthropic TypeScript SDK writes log messages at a configurable level. There are two controls: the `ANTHROPIC_LOG` environment variable and the `logLevel` option passed to the client, as in `new Anthropic({ logLevel: "debug" })`. If both are set, `logLevel` overrides the variable.

| Level | Messages shown |
| --- | --- |
| `'debug'` | Debug messages, info, warnings and errors |
| `'info'` | Info messages, warnings and errors |
| `'warn'` (default) | Warnings and errors |
| `'error'` | Errors only |
| `'off'` | No log messages |

The table runs from most verbose to least. All of this output exists for debugging, and its wording and layout may differ between releases, so code shouldn't depend on parsing it.

**What does `'debug'` record?** It records HTTP requests and responses, with headers and most bodies. Three kinds of body are skipped: those of file uploads and downloads, those of streamed responses, and those of error responses that the SDK goes on to retry. A streamed event that the SDK can't parse is the exception and does get logged.

**Are secrets hidden?** Partly. Some authentication-related headers, including `authorization` and `x-api-key`, are redacted. Sensitive data inside a request or response body might still be visible in the output.

**Is `'off'` completely silent?** It isn't, because deprecation warnings can show up regardless of level. For a deprecated model or a deprecated `thinking` setting, the SDK warns through `console.warn`, even in an application that has supplied its own logger through the `logger` option.